To end Claude's access to a linked service such as AllTrails altogether, and not just for a single chat, a person disconnects it. There is no waiting period, because Claude ceases accessing the app as soon as it is disconnected. The place to do this is Customize > Connectors in Claude: find the app there and disconnect it.